**The permission model of the Safety Cases API**

Five Google Cloud IAM permissions, known as the compliance permissions, authorize the Safety Cases API on Claude Models on Google Cloud (Anthropic managed). They have organization-wide reach: a holder is authorized for every workspace in the Anthropic organization. `roles/claude.admin` includes all five, and the other predefined roles, `roles/claude.user` and `roles/claude.viewer`, include none.

| Purpose | Route | Permission | Audit log |
| --- | --- | --- | --- |
| List cases | `GET /v1/compliance/review/cases` | `complianceReviewCases.list` | Data Access |
| Read one case | `GET /v1/compliance/review/cases/{id}` | `complianceReviewCases.get` | Data Access |
| List notices | `GET /v1/compliance/review/notices` | `complianceReviewNotices.list` | Data Access |
| Read a flagged item | `GET /v1/compliance/review/items/{id}` | `complianceReviewItems.get` | Data Access |
| Respond | `POST /v1/compliance/review/cases/{id}/respond` | `complianceReviewCases.update` | Admin Activity |

The names follow three resources. Cases have `get`, `list` and `update`, notices have `list`, and items have `get`.

The last row differs from the others in two ways. First, it is the sole write operation, and its effect is larger than the verb `update` suggests: a response to a Safety Case closes that case. A tool built on this API should treat the `respond` call as the closing action.

Second, it is the only compliance route that Google Cloud records in Admin Activity audit logs. The four `GET` routes are recorded in Data Access logs, which stay off until someone turns them on. In a project with default settings, the listing and reading that precede a response are not captured in Data Access logs.